**A restaurant bot that skips the reasoning step**

Reservations at a restaurant chain come in through a chat assistant running on Claude Sonnet 5.5. For simple bookings, the developer turns thinking off, and the app rewrites the system prompt mid-conversation when a guest picks another branch. Now the team wants Claude Sonnet 5.6 (`claude-sonnet-5-6`).

Both habits are risks. The Claude Platform release notes of December 21, 2026 warned that code written for Claude Sonnet 5.5 can break on Claude Sonnet 5.6, for example if it turns thinking off or edits a conversation's system prompt, tools, or earlier messages. Thinking, the model's reasoning before it answers, is always on for Claude Sonnet 5.6.

The instruction was to work through the Claude Sonnet 5.6 migration checklist before switching. For this app, that work includes revisiting the code that disables thinking and the code that changes the system prompt.